`transcript.json` is the file where the Claude Cookbook's Deepgram notebook (Python, published April 10, 2024) stores Deepgram's transcription response. The notebook opens the file for writing and saves the output of `response.to_json(indent=4)`, where `response` is the object Deepgram's transcription call returned.

```python
TRANSCRIPT_FILE = "transcript.json"

with open(TRANSCRIPT_FILE, "w") as transcript_file:
    transcript_file.write(response.to_json(indent=4))
```

The file shows up in the notebook's content directory. It may take a few moments to appear after the cell finishes running, and that small delay is normal.